A home-repair chat app diagnoses a problem first. Once the fault is known, it should drop the diagnostic lookups and offer parts ordering. To avoid losing cached prompt content, the developer sends every tool from the first turn, including ones that don't apply yet.

Mid-conversation tool changes remove that trade-off. The feature lets developers add or remove tools between turns of a conversation while preserving the prompt cache. It entered beta on July 24, 2026, on Claude Fable 5, Claude Mythos 5, Claude Opus 4.8, and Claude Opus 5.

Requests need the beta header:

```
anthropic-beta: mid-conversation-tool-changes-2026-07-01
```

With one of those four models and the header, the app starts with diagnostic tools and swaps in ordering tools on a later turn.